**Decision guide: does Business API Inbox for WhatsApp fit your team?**

Business API Inbox for WhatsApp is a Claude marketplace plugin made by IniTech Software (TimelinesAI). Four questions help to decide whether it suits a team.

*What kind of team is it?* The plugin is intended for sales and support teams. If yours is one of these, it matches the audience that the listing names.

*Where does the inbox live?* What the plugin manages from Claude is a TimelinesAI WhatsApp Business API inbox, so the fit depends on using TimelinesAI for those chats.

*Is there a number in place?* Three cases are possible. With a WhatsApp Business API number already connected to TimelinesAI, the requirement is met. With a number that is not connected, the requirement is not yet met, since the connection is part of it. With no number at all, the way forward is to set one up in TimelinesAI.

*Will someone review outgoing messages?* According to the listing, the messages sent through the plugin are real, and users should check them before sending. The listing also says that each action is carried out under the user's own TimelinesAI permissions. A team adopting the plugin should therefore plan for a review before each send and should know which TimelinesAI permissions its members hold.